**Q: We have collector maintenance this weekend. I plan to pause the Claude telemetry export and let it catch up on Monday. Will the weekend's spans be queued?**

No, they won't arrive later. In the Claude API's beta Update a Telemetry Destination request, you stop deliveries to a destination (your organization's OpenTelemetry export target) by posting this body to `/v1/organizations/telemetry_destinations/{destination_id}`:

```json
{"state": {"type": "disabled"}}
```

Spans produced while the destination is disabled aren't delivered afterward, so that destination will have a gap for the whole period. Sending `{"state": {"type": "enabled"}}` starts deliveries again.

If you disable a destination that is already disabled, it keeps its existing `reason`. The `state` field can't be `null`; omit it to leave the state unchanged.